`action == "lapsed"` selects Security posture activities in the Compliance API Activity Feed for attestations that ended automatically:

```sql
type == "org_security_control_attestation_updated"
AND action == "lapsed"
```

The cause is a mismatch: the control's check result, or its current value, is no longer the one on which the attestation was saved. A passed end date (`review_date`) is not what `lapsed` reports. The activity can come late, and the appropriate response is to review the control named in it.